You disable the customer-managed key (CMEK) on a Claude Platform workspace and leave the key of your own bucket untouched. When the CMEK has stopped working, one type of content in that bucket is beyond Anthropic's ability to decrypt, whatever you do with the bucket's key. The reason is the order of encryption: Anthropic encrypted the content under the CMEK before writing it, and the storage service's encryption under the bucket's key came second. Data handled in this way is Sealed Safety Data.